**One prompt or three for forecast scenarios in Claude?**

My instinct was to ask Claude for the base case today, then come back for upside and downside separately so each gets proper attention. Any reason not to?

Ask for all three together, and name them: base, upside and downside. When Claude builds them in a single run, the three cases stay on the same driver tree, the structure of drivers in your model. With that structure held constant, the cases differ only in their assumptions, and those are the part you can defend. Wording such as "run base, upside, and downside scenarios" in one prompt is enough to do it.